**Should my Zoom Team Chat webhook URL cap how many requests it accepts?**

Yes. Capping requests this way is called rate limiting, and the partner-built Zoom plugin for Claude recommends it in the security best practices of its team-chat skill, kept in the anthropics/knowledge-work-plugins repository on GitHub. Under its operational practices, the instruction reads "Add rate limiting on your webhook endpoint." The limit is something you add to your own endpoint, the one that receives Team Chat webhook requests. It comes alongside the plugin's other webhook advice, which is to verify requests with Zoom's mechanism for Team Chat subscriptions and to validate payload fields before use.